**Seeing the period's shape before the detail**

So that a teacher can see the shape of a class period before reading any detail, a math plan can open with a single line of phases and minutes, for example "Launch 8 → Explore 15 → Discuss 12 → Synthesize 5 → Exit 5". Alongside it sit plainly named materials, the named SMPs, and the standard's one verbatim quotation in a `special` callout, with code and short gist used everywhere else. Anthropic's `k12-lesson-plan-creation` skill groups these items in the section called "At a glance".